**Decision Guide: Where Should a Logo Come From in the S&P Global Funding Digest?**

The funding-digest skill, part of S&P Global's partner-built plugin in the anthropics/financial-services repository, places small company logos on a one-slide deal summary. Step 6 of the skill settles how each logo is obtained. These questions follow its reasoning.

**Does the company need a logo?** It does if it is featured in the slide's key takeaways or among its notable deals.

**Can Clearbit supply it?** No. The skill tells Claude not to use `logo.clearbit.com`, describing it as deprecated and consistently failing.

**What about another online logo service?** According to the skill, external logo CDNs (Brandfetch, logo.dev and Google Favicons) either require API keys or are blocked by network restrictions. It therefore prescribes a two-tier pipeline that runs locally.

**Is the brand in `simple-icons`?** The pipeline's `fetchLogo` function checks this npm package of brand icons first, and a match is returned with the source `'simple-icons'`. The skill estimates coverage at about 43% of typical deal flow companies. Expect good results for major tech brands such as Stripe, Anthropic, Databricks, Snowflake, Discord, Shopify, SpaceX, Mistral AI and Hugging Face, and weaker results for niche fintech, biotech or early-stage companies.

**What if there is no match?** Tier 2 takes over, and the skill credits it with 100% coverage. Its `generateInitialLogo` function uses the `sharp` library to render a 128×128 PNG: a gray `BDBDBD` circle with the company's first initial, uppercased, in bold white text, consistent with the slide's monochrome palette. The result carries the source `'initial-fallback'`:

```javascript
await generateInitialLogo(companyName, outPath);
return { path: outPath, source: 'initial-fallback' };
```